A new hire named Dele joins a fintech startup and asks where the team keeps its Claude Code setup. The answer so far has been a wiki page listing files to copy by hand from a colleague's machine, and nobody can say who changed what or when.

The project's `.claude` directory is the place for all of it. In Claude Code, that directory contains the project's agents, hooks, skills and settings. Skills go in `.claude/skills`, and custom subagent files go in `.claude/agents`. Because the directory sits in the repository, its contents are version-controlled and shared with the team through normal Git workflows. Once the team commits `.claude`, Dele gets the setup by cloning the repo, and any changes a teammate pushes arrive on his next pull.